Some threads in a Claude Managed Agents session are readable by the developer but closed to follow-up messages from the agent, and the server archives them by the time their run ends. This differs from a subagent's thread, which stays available until you archive it. The threads that behave this way belong to a workflow run, the phased background execution of a dynamic workflow in the multiagent orchestration beta. Progress is tracked through the run's phases.